Tomasz keeps a change log for his team's infrastructure and uses timestamps to work out when the trace export was last edited. One day the timestamp moves after he resends an identical token. Another day it stays still although a delivery has just failed.

Both results are expected for `updated_at`, a read-only attribute of the `anthropic_telemetry_destination` resource in the Anthropic Terraform provider. It records the time of the last change to the destination's configuration or state.

An update that sets a header value always changes `updated_at`, even when the value is the same as before. Changes to `delivery_health`, which holds the most recent delivery results, don't change it. The destination's workspace list works two ways: adding or removing a single workspace on the list doesn't change `updated_at`, but an update that changes the list does.